`ANTHROPIC_CONFIG_DIR` and the `active_config` file influenced credential order in the Python `anthropic` SDK v1 for the Claude API: when the variable was set or the file existed, the active on-disk profile was chosen before the workload identity federation variables. Version 2 checks the federation variables first. To stay on that profile in v2, set `ANTHROPIC_PROFILE` to its name, since a profile named that way ranks above the federation variables.